**Q: What is the Lacuna Research thing on the Claude marketplace?**

Lacuna Research is a connector for Claude, listed on the Claude marketplace, that does literature search in machine learning and AI. Its listing describes it as "Literature search over 2.3M ML and AI papers with full text, author profiles and research directions." Once it is added to Claude, the searchable material goes beyond titles: Claude can reach the full text of papers, profiles of the people who wrote them, and the research directions that the work belongs to. The subject is ML and AI research, and the 2.3 million figure is the listing's own count.